After a week of trimming, a developer on a payroll product has cut his agent's opening prompt to a fraction of its old size. Then the finance lead reports that the spend per resolved case has not fallen.

This outcome is possible on the Claude API. He used progressive disclosure: giving the model only essential context upfront and leaving the rest within reach, through a lookup tool or tools deferred with `defer_loading: True`. A smaller prefix does not always mean a cheaper task, because finding deferred context can take more tokens than reading it upfront would have. The savings depend on the shape of the agent's trajectory.

He should compare cost per task on his own eval, not just prefix size. If most cases consult the payroll rules anyway, keeping them in a cached system prompt is cheaper.